`vault_ids` accepts more than one vault when you create a session in Claude Managed Agents, which is in beta. A vault is a collection of credentials tied to an end user, and separate vaults can each contain a credential that matches the same thing. The tie is settled by a single rule: the first vault that has a match wins. With `vault_ids` holding vault A and then vault B, and both matching, the credential comes from vault A.